**Why does the ai-governance-legal onboarding interview care so much about whether we make AI products or only use them?**

The cold-start-interview skill, part of the ai-governance-legal plugin in Anthropic's claude-for-legal repository, holds that AI governance postures vary enormously. In its view, a company building AI products for enterprise customers (a builder) has almost nothing in common with one deploying off-the-shelf AI tools internally (a deployer). The interview therefore works out which of the two it is dealing with before anything else. Its stated reason is that "builder obligations and deployer obligations are nearly opposite exercises."